Two qualities, grounding and permission awareness, are claimed for the responses of an enterprise search product on the Claude Marketplace. Its listing names the means behind them as "Zoom’s unified context layer," which the product uses when it responds to a user in Claude. The product making this claim is Zoom Agentic Search for Claude, an AI enterprise search offering powered by Claude.